Because "value is in the eye of a belief system", a researcher should not leave the basis for judging a project unspoken: the framework for how the work creates value has to be explicitly stated and put first. Projects of different types also call for different metrics. These two ideas are the key insight and the core principle ("Pick the right optimization function.") of Skill 3, Optimization Function Selection, in the bio-research plugin of anthropics/knowledge-work-plugins.